An office manager at a small architecture firm, Helen arranges site-visit travel for the partners. Finding options is the easy part of her job, so she wants to know what a travel add-on for Claude can do beyond searching, especially around booking, changes and cancellations.

The AUTONOMAD plugin in the Claude marketplace lists twelve tools. Five are search tools, and the other seven are these:

- `create_booking_intent`
- `preview_booking_change`
- `request_booking_change`
- `cancel_booking`
- `get_updates`
- `get_capabilities`
- `message_autonomad`

The names show separate tools for previewing a booking change and for requesting one, along with a tool for cancellation and one for updates. Helen should note a condition that AUTONOMAD states: Claude can report what changed on a booked trip, but asking Claude to rebook or cancel requires adding AUTONOMAD's Trip Concierge.